**Crediting the technology without retiring the mascot**

Players of a language-learning game already know Pipo, the parrot who runs conversation drills and appears on the app icon. The studio has rebuilt Pipo's backend and wants to say what now drives him, yet nobody is willing to rename the character.

The new backend is Claude Managed Agents, in beta. Its branding guidelines include a form for partners that have an existing agent name: "{YourAgentName} Powered by Claude". The partner's name replaces the placeholder and the remaining words stay as written, so the store listing and the about screen can read "Pipo Powered by Claude".

The credit is a choice, since Claude branding is optional and plain "Pipo" remains fine. A variant built on "Claude Code" or "Claude Cowork" is out, because those names are not allowed. The game should keep its own branding.